More choice in how customers build agents and in where they deploy Claude is what Anthropic said two AWS offerings provide. The claim came in "New ways to build with Claude on AWS", an enterprise announcement dated Dec 2, 2026. The two offerings named there were Claude via AWS AI Factories and Claude Managed Agents for Amazon Bedrock.